Lena's offboarding script failed on its last line. A project had closed, and she wanted to detach its workspace from a rule. She had copied the argument order from the URL, passing the rule's ID first and the workspace's ID second, both by position.

In the Anthropic Python SDK, the beta method for taking a workspace off a federation rule has the signature `remove(workspace_id, *, federation_rule_id)`. The asterisk makes `federation_rule_id` keyword-only, meaning it has to be passed by name, and `workspace_id` comes first:

```python
result = client.beta.organization.federation.rules.workspaces.remove(
    workspace_id,
    federation_rule_id=federation_rule_id,
)
```

The request it sends is DELETE /v1/organizations/federation_rules/{federation_rule_id}/workspaces/{workspace_id}, where the rule's ID appears ahead of the workspace's ID, the reverse of the Python argument order. That mismatch is what misled Lena. The call returns a `WorkspaceRemoveResponse`.